# Decision guide: will this GitHub task work in a Claude Code cloud session?

Claude Code cloud sessions in Anthropic-hosted environments send GitHub operations through a GitHub proxy, which enforces its own rules. Check a task against them before handing it to Claude.

**Pushing a branch.** This is allowed, and the proxy doesn't restrict which branch a push updates. If some branches must stay untouched, set branch protection rules or rulesets on GitHub.

**Pushing a tag or deleting a branch.** The proxy rejects both, along with any other push of something that isn't a branch.

**Working with pull requests or issues through `gh`.** Subcommands built on GraphQL, such as `gh pr` and `gh issue`, fail with a 403 that begins `GitHub GraphQL is not available from Claude Code sessions`. Use REST instead, in the form `gh api repos/{owner}/{repo}/...`. Setting your own `GH_TOKEN` doesn't help, because the rule covers every request through the proxy regardless of credentials.

**Using Projects v2.** APIs that GitHub offers only in GraphQL, this one included, are out of Claude's reach through the proxy.

**Calling the API for a repository that isn't attached to the session.** Expect a 403 that starts with `GitHub access to` and contains `is not enabled for this session`.

**Reading code from an unattached public repository.** The URL decides the outcome. An archive from `github.com/{owner}/{repo}/archive/` or `codeload.github.com` gets that same 403, even though the repository is public. Committed files come through `raw.githubusercontent.com`, which the separate security proxy handles. That domain is on the default allowlist and stays reachable while the environment's network access allows the list.